**One variable, two rules: `ANTHROPIC_BASE_URL` in self-hosted Claude Managed Agents**

Operators of self-hosted Claude Managed Agents on Docker Compose handle `ANTHROPIC_BASE_URL` in opposite ways depending on the command, and a full-disk recovery tends to involve both.

**For API calls, use it.** Interrupting, archiving and deleting sessions are requests to your own server. cURL samples are written with `https://api.anthropic.com`, and that host must become `$ANTHROPIC_BASE_URL`. Skipping the replacement sends your credential to Anthropic.

**For the Compose restart, clear it.** Before restarting the database after a full disk, unset it together with the two credential variables. Left in place, their values are passed by Compose to your server, which uses them for model calls.

```bash
unset ANTHROPIC_BASE_URL ANTHROPIC_API_KEY ANTHROPIC_AUTH_TOKEN
export COMPOSE_FILE=docker-compose.yml:docker-compose.egress.yml
docker compose restart postgres
docker compose up -d
```

Run the last two commands from the Compose directory. The `COMPOSE_FILE` line is an example for a stack with extra Compose files: name every file, counting `docker-compose.yml` and any `docker-compose.override.yml`. A stack with a custom project name also needs it exported as `COMPOSE_PROJECT_NAME`.

**Right after the restart, you need it again.** If an agent's command was what filled the disk, it can run a second time, so interrupt that session without delay. After that, free more space: copy needed files, archive finished sessions from your API client, and run `docker compose exec sandbox cma-clean-workspaces now` from the directory holding `docker-compose.yml`, which permanently deletes volumes of sessions that are archived or past the idle limit.

Keeping one terminal for API calls and another for Compose commands lets each hold the right setting.